**Self-test: Workload Identity Federation calls in the Claude Admin API**

These questions cover Workload Identity Federation (WIF) management with the Claude Python SDK, where `client = anthropic.Anthropic()`.

**1.** An identity provider runs on a private network with no route from the public internet. Which `jwks` value does its federation issuer need?
*Answer:* `{"type": "inline", "keys": [...]}`, which uploads the signing key set.

**2.** You want Anthropic to fetch keys from one specific JWKS endpoint. What do you send?
*Answer:* `{"type": "explicit_url", "url": "..."}`.

**3.** What must a provider serve for `{"type": "discovery"}` to fit?
*Answer:* `/.well-known/openid-configuration` at the issuer URL.

**4.** Write the call that registers GitHub Actions as an issuer.

```python
client.organization.federation.issuers.create(
    name="github-actions",
    issuer_url="https://token.actions.githubusercontent.com",
    jwks={"type": "discovery"},
)
```

**5.** Write the call that creates a service account named `inference-worker`, and name the fields you expect back.

```python
client.organization.service_accounts.create(
    name="inference-worker", organization_role="developer"
)
```

*Answer:* The response is the new account. Among its fields are `id` (an `svac_...` value), `name`, `organization_role`, `created_at` and `type`, which equals `"service_account"`.

**6.** A colleague sends the issuer request over raw HTTP with an Admin API key in `x-api-key`. What is wrong?
*Answer:* The WIF endpoints under `https://api.anthropic.com/v1/organizations/` don't accept Admin API keys. The request needs an OAuth bearer token with the `org:admin` scope and the API version header.